**Q: In the riv2025-long-horizon-coding-agent-demo, am I right that screenshots only appear when the agent builds a frontend, and that the session parameters need an extra permission?**

Yes on both counts, going by the observability summary in LEARNINGS.md of Anthropic's archived AWS re:Invent 2025 demo repository. Screenshots stored in S3 are available when the agent generates a frontend, and you get them by setting the `SCREENSHOT_CDN_DOMAIN` environment variable.

The session parameters are two SSM parameters:

```
/claude-code/session-id
/claude-code/current-issue
```

LEARNINGS.md lists them as working once the `ssm:PutParameter` permission has been added.